**Fallback credit availability by platform**

Fallback credit, which lets a retry after a Claude refusal redeem a token, is offered in beta (`fallback-credit-2026-07-01`) on the Claude API, Amazon Bedrock including bedrock-runtime, Claude Platform on AWS, Microsoft Foundry, and Claude Models on Google Cloud in both its Anthropic managed and Google managed forms. Amazon Bedrock and the Google managed offering have no workspaces, so on those platforms the token is bound to the caller identity.